A draft sometimes precedes the final JSON when Claude Sonnet 5.5 is asked for JSON in the prompt, so a parser has to separate the two. For answers made of consecutive values, like line-by-line records, take the last group in which nothing but line breaks, commas, or spaces lies between values. The shortcut to avoid, since it would sweep in draft and final together, is slicing from the first `{` to the last `}`.